`anthropic.Anthropic()` creates the Python SDK client from which a streaming Claude Messages API request is opened. Entering `client.messages.stream(...)` in a `with` statement yields a `stream` object, and iterating over its `text_stream` gives the reply's text as it is generated. This example sends "Hello" to `claude-opus-5-6` with `max_tokens` set to 256:

```python
client = anthropic.Anthropic()

with client.messages.stream(
    model="claude-opus-5-6",
    messages=[{"role": "user", "content": "Hello"}],
    max_tokens=256,
) as stream:
    for text in stream.text_stream:
        print(text, end="", flush=True)
```